**What `"workflowKeywordTriggerEnabled": false` does and doesn't change**

In Claude Code's settings.json, `workflowKeywordTriggerEnabled` set to `false` has a narrow effect: typing the keyword `ultracode` in a prompt no longer triggers a dynamic workflow. It is not a switch for workflows as a whole. The `ultracode` effort setting keeps working, `/workflows` is still available, and saved workflow commands run as before.

```json
{
  "workflowKeywordTriggerEnabled": false
}
```